**Q: My chat UI keeps pastes separate from what the user types. I assume I can put pasted screenshots and pasted logs in the same paste field of the TypeScript Agent SDK?**

Logs yes, screenshots no. The field is `pasted_content` on `SDKUserMessage`, available from Agent SDK v0.3.277. Give it one entry per paste, either a string or an array of content blocks. Claude Code adds the text of each entry after the typed text, keeping your order, and it may put `<pasted_content>` tags around each paste.

Any block that isn't text gets ignored there, so a screenshot or document has to travel in `message.content`. Watch the size too: when the entries together with the content blocks inside them add up to more than 1,000, Claude Code disregards the entire `pasted_content` field.